**Thinking with tool use**

Thinking with tool use is the Claude Platform topic that describes how thinking works inside a tool loop, the repeated exchange between an application and the Claude API while tools are in use. Its rules cover four matters: which blocks to send back, how changes during a turn are treated, tool choice, and where thinking appears.